**What is guarded, and whose good behaviour is assumed**

An internal auditor reviewing an agent deployment asks two opening questions: what exactly is being defended, and who has to behave well for the defence to hold?

The threat model of openshell-policy, a reference in anthropics/claude-quickstarts for running Claude Managed Agents tools in NVIDIA OpenShell sandboxes, protects one thing: where a session's tools can send and fetch data over the network.

It names the parties that it trusts:

- **The policy owner**, with what each kind of agent may ever reach.
- **The operator and the agentpolicy account**, with everything on the sandbox host short of widening a ceiling, the signed upper limit on an agent's network access.
- **OpenShell**, to enforce the policy it is given and to log what it decided.
- **The Managed Agents API**, to report a session's agent truthfully.